**Progress updates in the MCP Python SDK: three code changes**

Progress updates are short messages in which an MCP tool says how far along it is, and they keep Claude Code from timing out a long call. With the MCP Python SDK, adding them takes three changes:

1. Start the function with `async def` instead of `def`.
2. Import `Context` and add the parameter `ctx: Context`.
3. Call `await ctx.report_progress(...)` whenever part of the work is finished.

```python
from mcp.server.mcpserver import Context

@mcp.tool()
async def install_on_tablets(version: str, ctx: Context) -> str:
    """Install a software version on all 12 tablets."""
    for tablet in range(1, 13):
        await install(version, tablet)
        await ctx.report_progress(tablet)
    return "All 12 tablets have the new version."
```